Claude Models on Google Cloud (Anthropic managed), the Claude API that Anthropic operates behind a Google Cloud project, controls access with Google Cloud IAM (Identity and Access Management). Its IAM roles are `roles/claude.admin`, `roles/claude.user` and `roles/claude.viewer`. Claude on Vertex AI, which Google operates, relies on Google's own roles for Vertex AI instead, so the roles help tell the two offerings apart.